Limits and residency choices that you configured on one Claude workspace don't carry over to another. Before any requests flow, look at spend limits and rate limits, and at data residency settings in the case of US-only inference. Check with your Anthropic account team first if your zero data retention (ZDR) terms were signed outside the Verification Portal. These steps apply to each new workspace that you create to keep ZDR-eligible customers' traffic apart from other traffic.